**Why lowering a request's token limit does not shrink advisor cost**

A developer whose executor model consults a stronger model for guidance might try to cut spending by reducing the top-level `max_tokens` on the Messages API request. That change does not restrict what the consulted model writes, and those written tokens account for the biggest share of the advisor's cost. This behavior belongs to Claude Platform's beta advisor tool, `advisor_20260301`, where the advisor model's output falls outside the top-level limit and needs its own control.